Claude keeps its reasoning apart from its answer, and the Messages API response reflects that separation with dedicated blocks next to the text. These blocks involve summaries, which are readable accounts of the reasoning, and signatures. An application that continues the conversation sends them back unchanged, even the empty ones. There are two kinds: the thinking block and the redacted thinking block.